Overnight, an agent reconciles orders for an online plant shop, and the storefront's OAuth access token expires long before morning. The developer is debating whether to add a timer that swaps in new tokens.

Claude Managed Agents (beta, header `managed-agents-2026-04-01`) handles the renewal for credentials of type `mcp_oauth` stored in a vault, which is the collection of credentials for one end user. The platform re-resolves credentials periodically, and for `mcp_oauth` that process also refreshes the access token if it has expired. No timer is needed.

Refreshing can still fail. When the refresh token is invalid, or the OAuth server returns an irrecoverable error, a `vault_credential.refresh_failed` webhook event is emitted. The developer's work moves to subscribing to that event and handling it. Calling `client.beta.vaults.credentials.mcp_oauth_validate(...)` in the Python SDK then shows whether to ask the shop owner to re-authorize or to wait and retry.